`"error"` mode of `prefix_mismatch_behavior` was observed on 2026-12-16 on the Claude API with a separate system prompt or tool set for each model. A switch from Claude Sonnet 5.5 to Claude Opus 5.5 returned a 400 on the switch. A route from Claude Opus 5.5 to Claude Sonnet 5.5 and back returned a 400 on the return. Both errors were raised on Claude Sonnet 5.5's `thinking` block. In `"drop_block"` mode, only the other model's blocks were dropped.